**Versions of the Claude code execution tool**

The code execution tool lets Claude run commands and work with files inside a sandboxed container that Anthropic operates. A request selects a version of the tool through the `type` string in its `tools` array. Three versions are current: `code_execution_20250825`, `code_execution_20260120` and `code_execution_20260521`, the last of which is the latest.

Moving among these three is a small edit. You change the `type` string and leave the rest of the request alone. Because all three versions return the same response block format, code that reads results from one of them can read results from the others. This Python request uses the latest version:

```python
client = anthropic.Anthropic()

response = client.messages.create(
    model="claude-opus-5-6",
    max_tokens=4096,
    messages=[{"role": "user", "content": "Calculate the square of 4321."}],
    tools=[{"type": "code_execution_20260521", "name": "code_execution"}],
)
```

An older, legacy version also exists, named `code_execution_20250522`. It differs from the current family in capability, since it could run Python and nothing else. Starting with `code_execution_20250825`, the tool supports Bash commands and file operations. The legacy version also went with a beta header, `code-execution-2025-05-22`, while none of the three current versions needs a beta header at all.

A type string therefore tells you what a codebase is dealing with. Seeing `code_execution_20250522` means Python-only execution behind a beta header. Seeing `code_execution_20250825` or a later date means Bash and file operations with no header to send.